Section 9.1, Statistical Hypotheses, in the clinical-trial-protocol skill from anthropics/healthcare has the protocol state two hypotheses for the primary endpoint. The null hypothesis (H0) is typically that there is no difference between intervention and control. The alternative hypothesis (Ha or H1) is typically that a difference exists, for a superiority trial, or that the intervention is non-inferior to control, for a non-inferiority trial. Superiority testing is typically two-sided at alpha 0.05, and non-inferiority testing one-sided at alpha 0.025.